# Briefing: security and data handling for Binder Gauntlet on Kubernetes

**Scope.** Binder Gauntlet's cluster guide (Route B, in Anthropic's anthropics/life-sciences repository) has a Claude Code session submit the GPU steps of protein binder design as Kubernetes Jobs. The guide states that this route has not yet been run on a customer's cluster.

**Identity.** Access follows least privilege. The identity is scoped to one namespace and has no node access. No pod holds a service-account token, and no secrets are mounted, because no step needs one.

**Job limits.** Under the rule "Bounded jobs only", each Job sets `backoffLimit: 0`, `automountServiceAccountToken: false`, an `activeDeadlineSeconds`, and limits on CPU, memory and GPU. It mounts no secrets and uses no network. Its command tees its output to `/work/logs/`, so a log remains even after a deadline kill. The Slurm equivalent is a script that carries `--time` and writes its log to the shared folder.

**Network.** Tool weights are baked into the container image and inputs sit on the work volume, so no step makes an outbound call. That is a property of the tools. It becomes a guarantee when the namespace has a default-deny egress policy, which applies only where the cluster's network plugin enforces NetworkPolicy.

**Data at rest.** The volume holds target files, every candidate sequence and model, and the scores. When the targets are the user's own, the guide treats these as confidential material. It advises placing the namespace and its storage where such material may live and removing the volume once the campaign is archived.

**Data sent to the model.** Only what the session reads goes to the model: job status, log tails, and the tables and files it opens. The bulk remains on the volume or the shared filesystem.